**An agent that recalls last week's project notes**

Picture a coding agent that should pick up on Monday the decisions it recorded on Friday, in a different conversation. On the Claude Messages API, Claude can write such notes into a directory of memory files and read them back later by using the memory tool. A developer who wants to write only the storage code can leave the tool's interface and the tool-use loop to the SDK's memory tool helpers.